**Claude Opus 5 narration prompt, stage by stage**

An example prompt for tuning down Claude Opus 5's narration in agentic work covers three stages of a task: the start, the middle and the finish.

```text
Before your first tool call, say in one sentence what you're about to do. While working, give a brief update only when you find something important or change direction. When you finish, lead with the outcome: your first sentence should answer "what happened" or "what did you find," with supporting detail after it for readers who want it.
```

It limits the preview to a single sentence, restricts mid-task updates to two triggers, and puts the result ahead of the detail.